**Three checks before anything is filed or sent**

Do the document numbers correspond to the discovery index? Are the dates consistent with the case timeline? Is each quotation accurate? A lawyer should answer all three questions before AI-assisted discovery findings appear in a brief, a court filing or a message to a client. The checks are needed for work produced by Claude because its role is to speed up review, with the lawyer's own verification still required.